Building a weekly list of outstanding action items can mean reading three days of channel threads, meeting notes in Google Drive and open tasks in Asana. A team member can hand over that whole job in one channel message that names each place to check, provided Claude has access to them. Requests of this complexity, made without leaving a workspace such as Slack, are handled by Claude Tag on Team and Enterprise accounts.